**Questions developers ask about preserved-thinking numbers**

Preserved thinking is a Claude API check on models such as Claude Fable 5.1 and Claude Mythos 5.2. A replayed `thinking` block must arrive with the same `system` prompt, `tools` and earlier messages that produced it. In `drop_block` mode, a block that fails the check is dropped and listed in `input_transformations`. A *break* is an edit to the history that causes such drops.

*Eight of my ten responses carry entries. Do I have eight bugs?*
Not necessarily. If a ten-turn conversation is edited once, at turn 3, entries appear on eight responses, and the conversation still has exactly one break. The invalidated reasoning is replayed and rejected again on each request after the edit.

*Can I deduplicate entries by their `path`?*
No. A path is a position, and positions change when the history is truncated or compacted, so the same block would be counted again at its new index. Follow the `path` into the request body that you sent, find the block, and use its `signature` as the identifier. A `redacted_thinking` block is identified by its `data`.

*My test conversations show no breaks. Is the harness safe?*
That depends on what the conversations replayed. Zero is the result you want when most turns send thinking blocks back to the API. On any other set of conversations, zero means that the measurement is broken, because the check had little or nothing to verify.

*What if real traffic has almost no thinking in it?*
Report that as a finding about exposure: little reasoning is at risk in this traffic. It does not clear the harness, because code that rewrites earlier turns causes no visible drops when there are no thinking blocks to invalidate.